**Single sign-on on a self-hosted Claude Managed Agents server**

Single sign-on lets each person or service call a self-hosted Claude Managed Agents server with a token from your OpenID Connect (OIDC) identity provider. The server reads the groups in the token and gives the caller a role from them. It adds to the default credential, a single shared key called the server API key. That key stays valid after single sign-on is enabled and acts as an administrator credential.